Nothing about a Claude API call changes between JDK versions supported by the Anthropic Java SDK; what differs in the examples is the entry point and the print statement. A pre-25 program needs `public static void main(String[] args)` inside a class and outputs with `System.out.println(...)`. The shorter forms, bare `void main()` and `IO.println()`, are there because the examples are JDK 25 compact source files.

```java
// JDK 25 compact source file
IO.println(textBlock.text());

// Earlier JDK
System.out.println(textBlock.text());
```